**Automatic cleanup and the Kubernetes upgrade**

A seed supplier's agents write planting forecasts to files and come back to them weeks later. Its operator runs self-hosted Claude Managed Agents 0.17.0 on Kubernetes, has old files cleared after a set number of days, and wants nothing that a session depends on to disappear during the move to 0.20.0.

The setting behind that cleanup is `dispatcher.retentionDays`. When it is more than `0`, release 0.17.0 and earlier can delete files that a session still needs. Set it to zero before upgrading:

```yaml
dispatcher:
  retentionDays: 0
```

The change must be applied to the old release first. A team that deploys through Argo CD or a similar tool applies it through that tool. If any agent was paused, the value stays at `0` until that agent's sessions have run again.